How does a client tell which agent actions need a person's sign-off? A Go developer building a school facilities tool faces this question, because the principal wants to review gym bookings that the agent proposes while it continues with other chores.

The session runs on Claude Managed Agents (beta, header `managed-agents-2026-04-01`) with async tools, which let the agent work while tool calls are open. The signal is on the call's own event. An `agent.tool_use`, `agent.mcp_tool_use` or `agent.custom_tool_use` event needs review when its `evaluated_permission` is `ask`. In Go and C# the field is `EvaluatedPermission`, and in Java and PHP it is `evaluatedPermission`.

On seeing `ask`, the client shows the call to the principal, keeps reading the stream, and sends a `user.tool_confirmation` event with her decision. The waiting call doesn't stop the agent's other work.